**Q: On my Windows work PC, resuming a Claude Code session fails with something about EBADF and the transcript file. What does that mean, and do I lose the session I'm in?**

The message begins `Windows reported an error (EBADF) when Claude Code read this session's transcript file`. The saved transcript opened normally, and then reading it failed with the system error EBADF. That error doesn't say why, but it can happen when security, encryption or endpoint-management software intercepts file reads.

What follows depends on how you resumed. A `claude --resume` or `claude -p` command exits with code 1 after the message. After `/resume` inside a session, your current session keeps running. The explanation follows the command's own failure line, such as `Failed to resume session <session-id>`.